Typing quickly between calls, a sales lead asks for a roundup of five Slack channels and misspells one of the names. He wonders whether the mistake will sink the whole request or whether the channel will just vanish from the result without a word.

The instructions rule out both. He is using the channel-digest command from the partner-built Slack plugin in the GitHub repository anthropics/knowledge-work-plugins, which takes comma-separated channel names and summarizes recent activity in each. The command has Claude look up every channel's ID with the `slack_search_channels` tool. For a name that can't be found, it says: "let the user know and continue with the remaining channels."

In his case, Claude is told to report that the misspelled name could not be found and to carry on with the other four. He can then run the command again with the corrected name.